**Q: Never touched `prefix_mismatch_behavior`. Is it safe to change my system prompt partway through a chat that resends thinking blocks?**

Don't count on it. Anthropic's October 2026 prompt cache tests left `prefix_mismatch_behavior` unset and edited the system prompt mid-conversation, with each request sending an earlier thinking block back. Those edits were accepted because the API let the failing thinking blocks through. The requests ran on an Anthropic-internal organization.

On the Claude API, the same edit on a request that returns an earlier thinking block can get a 400 error on Claude Fable 5.1, Claude Opus 5.5, Claude Sonnet 5.5, and Claude Haiku 5.5. The cause is the prefix check on thinking blocks, so those accepted test requests don't show that yours will pass.